Separating the reasoning from the final answer in a Claude API response means sorting content blocks by type. With extended thinking, the two arrive in different blocks under different attribute names: reasoning in `block.thinking` and the answer in `block.text`. Python code iterates over `response.content` and tests `block.type` against `"thinking"` or `"text"` before reading the matching attribute.

```python
thoughts = [b.thinking for b in response.content if b.type == "thinking"]
answer = [b.text for b in response.content if b.type == "text"]
```